**Authenticating to add, list or remove a federation rule's workspaces in the Claude API**

Managing the workspaces on a federation rule in the Claude API, whether adding one, listing them or removing one, cannot be done with an Admin API key, since those keys are not accepted. Two routes supply a working credential. A workload identity federation rule can provide it, or it can be obtained by running:

```bash
ant auth login --scope org:admin
```

Either way, what all three endpoints require is an OAuth access token with the `org:admin` scope.